An internal checklist at a bicycle manufacturer said to click **Finish setup** once Anthropic approved its application, filed from a link sent by the vendor of its spreadsheet assistant. The developer following it sees something else: **You're approved**, with a **Set up organizations** button.

On the Enterprise Frontier Safeguards (EFS, in beta) application page in Anthropic's Verification Portal, this pairing means the EFS terms aren't open to the company. The route to EFS is to click **Contact support**. The approval still has value in the meantime. Where Legacy zero data retention (Legacy ZDR) applies, the company can get the data retention exemption, which lets Covered Models, the models that require data retention, run under the vendor's Legacy ZDR. That needs no terms, only telling the vendor about the approval, and it requires that the vendor has completed its own steps with Anthropic.